# The seven states of the claude-desktop-buddy desk pet

Anthropic's claude-desktop-buddy repository contains an example desk pet built on an ESP32. The pet connects to Claude for macOS or Windows over Bluetooth Low Energy (BLE), through a link called the bridge, and it reacts to activity in Claude Cowork and Claude Code. Its behavior is divided into seven states, named `sleep`, `idle`, `busy`, `attention`, `celebrate`, `dizzy` and `heart`. Each state has a trigger and an animation of its own, and the triggers fall into three groups.

**Connection.** While the bridge is not connected, the pet is in `sleep`, with its eyes closed and its breathing slow. With the bridge connected and nothing urgent going on, it is in `idle`, where it blinks and looks around.

**Claude's activity.** Sessions that are actively running put the pet in `busy`, and it appears to sweat and work. A pending approval, meaning a permission prompt that awaits an answer, puts it in `attention`. The pet looks alert in that state, and the device's LED blinks. A level up comes every 50K tokens and triggers `celebrate`, which shows confetti and a bouncing pet.

**The owner's actions.** Two states respond to what the person at the desk does. Approving a prompt in under 5 seconds brings on `heart`, in which hearts float on the screen. Shaking the stick, as the handheld device is called, brings on `dizzy`, in which the pet wobbles with spiral eyes.